# Worked Example: Reviewing a Rename with Replay Theater

Replay Theater, a Claude Code mod from the anthropics/claude-code-playground repository, replays the file edits of Claude's last turn. This walkthrough follows the case its builders tested in Claude Code, with Claude Sonnet 5 used for the test runs: a rename across three files that made 5 edits.

**The turn ends.** A one-line hint appears above the prompt, showing the edit count and a Replay button:

```text
▶ Replay: 5 edits (press r)  [ Replay ]
```

**The pane opens.** It displays a single edit, naming the file and the tool, counting added and removed lines, and showing a short diff in red and green. Numbered cells in a strip stand for the five steps, with the current cell highlighted.

**Stepping forward.** Pressing `n` on the first step advances to the next, and the header reads "step 2 of 5". Pressing `p` goes back. The Prev and Next buttons accept mouse clicks too. In the test, the pane stepped through all 5 edits with Prev, Next and Close.

**Reading a diff.** Every step is kept short. Since a Write can replace a whole file, the diff retains just one line of context around each change and stops at 12 lines per step, followed by "… N more lines".

**A new file.** The builders also tested a Write that created a new file. It showed as one step.

**Finishing.** Either `c` or `Escape` closes the pane, as does a click on Close.